**Q: On which client requests is my MCP server allowed to come back and ask for more information?**

Four of them, according to SEP-2322, the Model Context Protocol proposal for Multi Round-Trip Requests (created 2026-02-03). A server MAY answer with an `InputRequiredResult`, the incomplete result that asks the client for input, in response to `GetPromptRequest`, `ReadResourceRequest`, `CallToolRequest` and `GetTaskPayloadRequest`. It MUST NOT send one on any other client request. The proposal builds on SEP-2260 and restricts server-initiated requests further, because many client requests have no clear use case for asking the client for more. This reduced scope is a breaking change from the specification that preceded it. Since SEP-2322 is preserved as accepted, the current MCP specification governs later revisions.